Hollis, a school district technician, wrote a PowerShell script that prints a short usage message. Out of habit he planned to register it the way he launches it by hand, with `powershell` in front, a flag after the file name, and a pipe at the end.

That form doesn't fit the status line in Claude Desktop on third-party (3P), the line of organization text above the message box (version 4.4212.0 or later). The `command` field of the `sessionStatusLine` key takes only the program's full path, with no arguments or shell syntax. In JSON, each backslash in a Windows path is doubled:

```json
{ "sessionStatusLine": { "command": "C:\\Program Files\\Example\\status-line.ps1" } }
```

For a macOS or Linux device, the same key looks like this:

```json
{ "sessionStatusLine": { "command": "/opt/example/bin/status-line" } }
```

Hollis moves the flag's logic and the filtering into the script itself.